A landscaping company's job-costing app depends on a folder named `financial_skill`, already uploaded for Claude. The release script should publish the edited folder and run on exactly that upload, whatever colleagues push afterward.

This is version pinning for a custom Agent Skill. With the Python SDK, create the version from the whole folder and pass its ID as `version`:

```python
import anthropic
from anthropic.lib import files_from_dir

client = anthropic.Anthropic()

new_version = client.skills.versions.create(
    skill_id="skill_01AbCdEfGhIjKlMnOpQrStUv",
    files=files_from_dir("financial_skill"),
)

response = client.messages.create(
    model="claude-opus-5-6",
    max_tokens=4096,
    container={
        "skills": [
            {
                "type": "custom",
                "skill_id": "skill_01AbCdEfGhIjKlMnOpQrStUv",
                "version": new_version.id,
            }
        ]
    },
    messages=[{"role": "user", "content": "Cost out the patio job"}],
    tools=[{"type": "code_execution_20250825", "name": "code_execution"}],
)
```

Sending `"version": "latest"` would always pick up the most recent version. That suits development, but in production an upload by anyone in the workspace would immediately change what the app runs.